**Q: I want our hook to stay packaged in a Claude Code plugin, but I don't want it running from the copy in `~/.claude/plugins` that developers can edit. How?**

Have Claude Code run the force-enabled plugin from a local marketplace that developers can't write to:

1. On each machine, deploy the plugin's marketplace to a directory only an administrator can write to, parent directories included.
2. Declare that directory by absolute path in the managed `extraKnownMarketplaces` setting.
3. List the plugin in the marketplace by relative path, which makes Claude Code run it from that directory.

This makes the hook harder to edit. Install any Node.js packages the plugin needs in its folder there, and add the directory to `strictKnownMarketplaces` if you use that restriction.